**Enumerating Artifacts across a parent organization**

To see which Artifacts the organizations under a parent organization own, send an HTTP GET to `https://api.anthropic.com/v1/compliance/apps/code/artifacts`. Nothing has to follow the path: Anthropic's example call adds no query parameters and sends no body. Artifacts that were permanently deleted, removed by data retention or owned by a since-deleted child organization are left out of the results, and so are the Artifacts in a chat message's `artifacts` field, which are a separate resource. This operation of the Claude Compliance API is named List Code Artifacts.